**A handler that emptied the whole queue**

A data pipeline at a media company discards any session ID that returns 404 with `not_found_error`. One night it discards every queued ID for sessions run on users' machines, known in the Compliance API as local sessions.

Two different responses from the local session endpoints share that status and type:

```text
Local session not found.
```

```text
Local sessions are not available.
```

The first concerns one ID that matches no readable session. The second means the endpoints are unavailable to the parent organization, whatever the ID, and it can be temporary.

The usual Compliance API rule is to match on status code and `error.type`. Here only the message text tells the responses apart, so the handler must read it. Remove an ID for the first message once the list confirms it is absent. Keep IDs for the second.